Because a great deal of work takes place in browsers, Anthropic argued in August 2025 that an AI able to view the user's page, press buttons and complete forms would be substantially more useful, and it called such AI inevitable. Agents built on frontier models that operate browsers had already started to appear, so Anthropic considered solving their safety problems especially urgent. These views framed the August 25, 2025 pilot of its browser extension, Claude in Chrome.